The crm-autopilot skill, part of Anthropic's small-business plugin in the GitHub repository anthropics/knowledge-work-plugins, includes a worked example titled "Example: log email to an existing deal (happy path)". Using made-up sample data, it walks through logging an email thread to a deal that already exists in HubSpot. The scenario is the uncomplicated case: the contact already exists, the deal resolves unambiguously, and the activity logs cleanly. The sample contact is Sarah Lin of Acme Corp, and the sample deal is "Acme Q2 Expansion".